The Microsoft Visual C++ (VC++) runtime libraries are DLLs that, according to the Zoom plugin's deployment guide in Anthropic's knowledge-work-plugins repository, must be distributed with a Windows app built on the Zoom Meeting SDK. Which DLLs are needed and where they go depend on the architecture. The guide gives separate instructions for x64, x86 (32-bit) and ARM64: x64 and ARM64 deployments remove the `bin/aomhost` directory, while x86 deployments copy the DLLs into both `bin` and `bin/aomhost`.